Idle connections drop, which puts very long non-streaming requests to the Claude API at risk. For that reason the Python SDK refuses any non-streaming call that it estimates will run beyond roughly 10 minutes, a situation that a large `max_tokens` value brings about. The refusal reaches the calling code as a `ValueError` raised by the SDK.